**Is there an `invert` or `minimize` flag for hillclimb metrics? Delta colours look backwards on my penalty score.**

The field you want is `better`. It is an optional property of each `Metric` in a `hillclimb/v2` `state.json`, and it drives how `report.html` colours deltas. It takes one of two values, `"higher"` or `"lower"`. Leaving it out means `"higher"`, which explains your colours: the report is treating a rising penalty as progress. Set it on the penalty metric:

```json
{ "id": "penalty", "kind": "float", "better": "lower" }
```

Because `better` lives on the individual metric, one report can hold a mix. An accuracy metric keeps the `"higher"` default while the penalty uses `"lower"`.